Throttling or blocking is the response Anthropic recommends for people who make repeated attempts to circumvent a Claude product's limit. It goes together with watching for replies from Claude that exceed what the limit allows. Both activities fall under "monitor the limit," a guardrail for non-promptable offerings, which are offerings whose product enforces restrictions on what end customers can send, what they can see, or both.